`demand-intake`, the litigation-legal plugin's skill for gathering context ahead of a demand letter, finishes by handing off to drafting. The skill, published in Anthropic's claude-for-legal repository, has Claude end with this message:

> Intake saved. When ready: `/litigation-legal:demand-draft [slug]`

The command in that message invokes `demand-draft`, a separate skill that reads the saved `intake.md`. The `[slug]` placeholder is the short identifier generated for the demand, which also names the folder holding its intake file.